**When `display: "summarized"` delivers its text**

`display: "summarized"` asks for summaries of the model's thinking, and their arrival time depends on the model. Claude Sonnet 5.5 streams each summary while the reasoning is under way. Claude Sonnet 5.6 holds each summary until the reasoning has ended, although the rest of the response still streams. No API error signals this change. A client that streams from Claude Sonnet 5.6 needs an update so that it shows progress and avoids timeouts while it waits.